**Choosing the day for an artifact activity report**

Each call to the Claude API's Get Artifact Activity endpoint (`GET /v1/organizations/analytics/artifacts`) covers one UTC day, and the caller has to say which one. A value such as `2026-09-01`, in year-month-day order, selects September 1, 2026 in UTC. Days before 2026-01-01 cannot be requested. The query parameter that carries this YYYY-MM-DD value is `date`, and it is not optional.